**Design note: pipeline credentials for the Anthropic Terraform provider**

This note covers CI jobs that run the Anthropic Terraform provider (`anthropics/anthropic`, beta) against the Claude API.

**Mechanism.** Jobs authenticate through Workload Identity Federation, in which the job presents an identity token and receives an access token. Each job uses a federation profile and picks it by setting `ANTHROPIC_PROFILE`.

**Rejected alternative.** Setting `ANTHROPIC_FEDERATION_RULE_ID` and the other federation environment variables in place of a profile was ruled out. A single `terraform apply` makes two connections. On GitHub Actions, by default, the API accepts an identity token just once, and there the variables fail. A profile avoids the problem because it saves the access token for the second connection.

**Scope for Managed Agents jobs.** Agents, environments, vaults, memory stores and deployments need a credential that acts in one workspace. For federation, that is a profile with the `workspace:developer` scope. The other credentials that qualify are a plain `ant auth login`, a workspace-scoped API key, and an unscoped API key with `workspace_id` set. API keys are a last resort, for when neither federation nor a login works.

**Scope for organization jobs.** A job that manages organization resources uses a federation rule with the `org:admin` scope. The rule must target a service account whose `organization_role` is `admin`. The Claude Console is the only place where such a rule can be created, so that step happens before the pipeline's first run and outside Terraform.

**Why not an Admin API key for organization jobs?** Its reach is partial. Of the provider's main organization types it handles `anthropic_workspace`, `anthropic_workspace_member` and `anthropic_external_key`. It leaves out the service account types and the federation types, such as `anthropic_federation_rule`.